Suppose a Zoom app works with the current user's team chat: it sends, updates and deletes messages, reacts to them, marks them read or unread, and sends or uploads chat files. It also creates and deletes reminders, adds, removes or lists bookmarks, lists and deletes scheduled messages, fetches a message or a forwarded message, and lists the user's messages. These 16 APIs all belong to the classic OAuth scope `chat_message:write`, as recorded in the oauth skill reference `classic-scopes.md` of the Zoom plugin in anthropics/knowledge-work-plugins.